A DevOps engineer at a robotics firm builds the runner image for the company's own Claude Code infrastructure, and she wants her policy file to travel with that image.

Claude Code supports this for cloud sessions routed to a self-hosted environment. An ordinary cloud session runs on Anthropic-managed VMs and receives only server-managed settings, the ones pushed through the admin console. A session routed to a self-hosted environment also reads the managed settings file in the runner image. Whether that file applies follows the rules for how Claude Code combines managed sources, so placing it in the image doesn't guarantee that it takes effect alongside console settings.

The provider changes the picture. Self-hosted sessions on Amazon Bedrock or Google Cloud's Agent Platform don't receive server-managed settings. If her runners use either one, rules entered in the admin console won't reach them, and she should put those rules in the image's file.